Event listeners come first in a Zoom Video SDK Flutter app: they are registered when the SDK client or context is initialized. Only then does the app generate or fetch its session token from the backend. Joining the session and establishing media streams follows, and the final stage is handling participant, media and control events while the session is active. That sequence is the lifecycle order given in the Zoom plugin's preflight runbook for Video SDK Flutter, in anthropics/knowledge-work-plugins.